**Ten clients, one purple gradient**

Lena runs a small agency and notices that pages generated for different clients keep arriving with the same font and a purple fade on white. She needs each client's page to look like its own.

The frontend-design skill, an example set of custom instructions for Claude in Anthropic's November 19, 2025 article "How to create Skills: Key steps, limitations, and examples", forbids this look. Claude is told never to use generic AI-generated aesthetics. The skill's examples are overused font families (Inter, Roboto, Arial, system fonts), clichéd color schemes (particularly purple gradients on white backgrounds), predictable layouts and component patterns, and cookie-cutter design that lacks context-specific character.

A second rule covers repetition. The skill says no design should be the same, asks for variation between light and dark themes, fonts and aesthetics, and bans converging on common choices, such as Space Grotesk, across generations.